**I'm auditing an old repo of Claude Platform tool integrations. Which strings should I grep for to find code with a documented migration path?**

Search for these two:

```
computer_20251124
skills-2025-10-02
```

A hit on `computer_20251124` points to Computer Use code. The documented migration goes from that identifier to `computer_toolset_20260801`. A hit on `skills-2025-10-02` points to code that uses the Skills API, which is served at `/v1/skills`, and there are documented migration steps away from that identifier as well. These are two separate migrations for two separate features, so file them as separate tickets. Follow the steps in the Computer Use documentation for the first and the steps in the Skills guide for the second.